# Archive or delete: choosing what to do with a finished Claude project

A classic project in Claude that you have stopped using can be archived or deleted. Archiving clears clutter from your project list while preserving the project, and its conversations stay accessible. Deleting is final. Three questions settle the choice.

**Could you want the project again?**
Archive it. Deletion permanently removes the project, and its chats, files, and instructions go with it. None of these can be restored afterward. An archived project keeps its members, permission levels, and project knowledge, and unarchiving brings it back exactly as it was.

**Did you upgrade this project?**
Keep the original, even though a new project now exists. Deleting the original permanently erases its chats, and those chats vanish from the new project as well.

**Is the project already archived?**
It can't be deleted in that state. The delete option shows up only after you unarchive the project, so removal takes two stages: unarchive first, then delete.

| Situation | Action |
|---|---|
| You might refer to the project later | Archive it |
| It is the original of a project you upgraded | Keep it |
| It is archived and you want it gone | Unarchive it, then delete it |
| It is active, was never upgraded, and holds nothing you need | Delete it |

Archiving is not a way to cut off access to a shared project, since it doesn't remove members or reset sharing permissions. To revoke someone's access, remove them in the project's sharing settings.